Constructor arguments occupy the first of five tiers the Anthropic SDK checks for a Claude API credential, and `ANTHROPIC_API_KEY` / `ANTHROPIC_AUTH_TOKEN` occupy the second. Below them come an explicit `ANTHROPIC_PROFILE`, the Workload Identity Federation environment variables (used for short-lived, identity provider based authentication), and finally the implicit active profile. The first tier to yield a credential is the one used, so either of the top two overrides the lower three.